When an agent built on Claude Managed Agents acts for many end users with separate credentials, the documented pattern is one vault per end user, with `external_user_id` stored in metadata. A vault is the primitive used for per-end-user credentials. The docs illustrate the arrangement with an invented case, "Alice's Slack digest", which appears on the Vaults page.